**Three small business users of Claude compared: Durr, Miller and Rollwagen**

Lina Ochman, Anthropic's Head of U.S. SMB, named these three people in her September 10, 2026 article on the Claude SMB Tour, Anthropic's series of hands-on workshops for small business owners.

| Person | Organization | What Ochman reported |
|---|---|---|
| Quentin Durr | A growth systems company he co-founded | He found real use cases in his work only once skills and connectors arrived |
| Pat Miller | Small Business Owners Community | Claude Cowork handles production, and he teaches Claude to other solo founders |
| Carrie Rollwagen | Infomedia, a 35-person web firm | She built a two-hour internal Claude training |

Durr's case concerns his own adoption. He left an 18-year banking career to go all in at his company, and he told Anthropic that years of using AI models had not produced real use cases in his actual work until skills and connectors came along.

Miller and Rollwagen both teach, but to different audiences. Miller's is external: he runs a nationwide solopreneur group and a daily podcast that, he says, could not exist without Claude Cowork on production. Rollwagen's is internal. An SVP at Infomedia, she created her training after the Birmingham workshop. At the time of the article it had filled four times and had shifted staff from administrative work to creative roles without shrinking the team.

Teaching was common among the people the tour reached. Ochman wrote that about one in five attendees already worked as a consultant or educator for other small businesses, and that several owners had become one since.